Searching a ClickUp workspace and viewing its contents from Claude is the job of three tools. For a search there is `clickup_search`. To see how the workspace is arranged, the tool is `clickup_get_workspace_hierarchy`, and to see its tasks the tool is `clickup_get_workspace_tasks`. All three appear among the tools of the ClickUp connector, the Claude marketplace listing that connects AI agents to ClickUp.